# Decision Guide: Choosing a Severity Level with the incident-response Skill

An alert that needs a severity assessment is one of the triggers for the incident-response skill in Anthropic's Engineering plugin (repository anthropics/knowledge-work-plugins). The other triggers are phrases such as "we have an incident" or "production is down", a mid-incident status update, and a blameless postmortem after resolution. The skill accepts the alert, or a description of the incident, as its argument.

Severity is assessed in Triage, the first of the skill's four phases, which is followed by Communicate, Mitigate and Postmortem. The questions below map onto the skill's classification.

**Is the service down, with all users affected?** The incident is SEV1, and the response is immediate and all-hands.

**Is a major feature degraded, with many users affected?** That is SEV2, which calls for a response within 15 minutes.

**Is it a minor feature issue that affects some users?** Classify it as SEV3 and respond within 1 hour.

**Is the issue cosmetic or low in impact?** It is SEV4, and the response time is the next business day.

Triage has two more tasks besides setting the level. The affected systems and users are identified, and people are assigned to roles, which the skill names as IC, comms and responders.

Communication comes next. The skill's guidance asks for clear, factual updates at a regular cadence, and each update should answer four questions: what is happening, who is affected, what is being done, and when the next update is.